Not everything in the queue is a session, a developer at a school-bus routing company has learned, so she starts adding a filter to her loop that inspects each item before handling it. Her route-planning agent uses Claude Managed Agents with a self-hosted sandbox, where her Python worker claims work items from Anthropic's queue and executes the tools.

The filter is unnecessary. `handle_item`, the worker method that services one claimed item, skips non-session work items on its own and force-stops them. A drain loop therefore needs no `work.data.type` check and can pass along everything the poller yields:

```python
async for work in client.beta.environments.work.poller(
    environment_id=environment_id,
    environment_key=environment_key,
    block_ms=None,
    reclaim_older_than_ms=2000,
    drain=True,
    auto_stop=False,
):
    await client.beta.environments.work.worker(workdir="/workspace").handle_item(
        work_id=work.id,
        environment_id=environment_id,
        session_id=work.data.id,
        environment_key=environment_key,
        work_secret=work.secret,
    )
```